**Anthropic's writes to our customer-owned storage bucket are landing, yet `status.healthy` is still `false`. Can I just wait for the recovered webhook?**

Waiting on `external_storage.recovered` is unreliable: that organization webhook event (beta, Claude API) might never arrive. Fetch the bucket's status yourself through the Admin API instead.

There are two things to consider. First, `status.healthy` reflects Anthropic's daily check, so after a repair it typically remains `false` until the next check passes. Second, working writes don't prove the bucket will pass. A changed setting can fail the check while writes succeed, and a newly added lifecycle rule is one example. Review what was changed in the bucket's configuration recently.